**Similar outcomes, different routes: claude.ai and Slack under Claude Tag read-only mode**

Read-only mode, part of the beta Claude Tag API for Claude Enterprise organizations, judges a manual action partly by where a person takes it. Several outcomes that are closed in claude.ai can still come about through Slack.

Consider taking a channel out of Claude Tag. Removing it is refused, with one exception for a channel that has a setting that stops the API from removing it. Deleting the channel in Slack is allowed, and the deletion removes it from Claude Tag as well.

Workspaces follow a like pattern. Disconnecting a workspace or an Enterprise Grid in claude.ai is refused. Uninstalling Claude's Slack app is allowed, although it can disconnect a workspace and delete the workspace's data.

Setting a channel up shows the same split. Doing so in claude.ai's administrative settings is refused, yet adding Claude to a channel in Slack can set it up. Normally that route is closed where Claude is off. A Slack Connect channel, meaning one shared with another organization, is the special case: if Claude can't confirm that a full member of your organization added it, the channel can be set up even where Claude is off, and it then stores `restrict` as its guest policy.

Among the settings, `instructions` and `model` depend on location too. A change to either goes through only when it is made in Slack on a group direct message. The environment setting, `environment_id`, has an exception based on purpose instead: a change is accepted only to start or stop using a self-hosted runner pool.